The VideoRecompress Studio plugin for Claude comes with two components. One is named Videorecompress Studio and runs on the user's computer. The other is contenta-video, which compresses and re-encodes video files by way of the VideoRecompress Studio CLI, a command-line interface whose command is `videorecompress`. Both components appear under "What's included" on the plugin's claude.com marketplace listing.